Developers building on Zoom Phone bring recurring problems to the Developer Forum, such as sign-in that stalls, missing webhook events and incomplete lists. The most common recent ones are gathered as a checklist, each group of questions paired with an answer pattern. That checklist ships in the phone skill of the partner-built Zoom plugin for Claude, hosted on GitHub in anthropics/knowledge-work-plugins, and is titled "Forum-Derived Top Questions (Phone)".